**Giving sandbox code a key without revealing its value**

A script in the sandbox may need a secret that it should not be able to read. Claude Managed Agents (beta) handles this by holding the real value outside the sandbox, so that a placeholder is all the code sees. Use of the secret is bounded by the environment's allowed hosts, by the injection location, and by the credential's own allowed hosts. This kind of vault secret is the environment variable credential.